One catch-all exception handler wraps the whole test loop of a sports-recap generator built on the Claude API. Anything that goes wrong returns zero. A teammate suggests returning a pass instead, "since it wasn't the model's fault."

Both defaults corrupt the headline score of the eval, because either one silently mixes non-model events with real answers. The runner, the code that executes and records each case, needs explicit handling for six events:

1. a timeout
2. an API or rate-limit error that persists after retries
3. output that cannot be parsed
4. a response cut off at `max_tokens`
5. a tool that threw
6. a grader (the scoring step) that itself failed

Attempts that never produced scorable output are logged in `errors.jsonl` with a failure class. A recap clipped at `max_tokens` stays in `results.jsonl` with its `stop_reason` and `status: truncated`.